**What's the trade-off in lowering the memory sync interval?**

*Two of my agents run at the same time against one memory store, and I'd like them to see each other's notes sooner. Any downside to a shorter interval, and can I promise a maximum delay?*

A shorter interval does help: on self-hosted Claude Managed Agents (beta) workers, it narrows the window in which the other session reads stale memories. The price is more requests to the memory store. You can't promise an upper bound, though. An edit travels in two hops: the writing session's worker has to upload it in a sync, and the reading session's worker has to download it in a sync of its own. Workers check the interval only after sandbox tool calls, so the total wait has no fixed length.